**Automatic feeds for state regulators and EU DPAs in the regulatory-legal plugin?**

There are none for those. According to the coverage note in the `/regulatory-legal:cold-start-interview` skill in Anthropic's claude-for-legal repository, the plugin has structured feed support for US federal agencies through the Federal Register API, and for the SEC, the FTC and the CFPB. State regulators and EU data protection authorities (DPAs) are supported, but only through RSS URLs that you provide or through manual entry, since no automatic feed exists for them. Non-US regulators outside the plugin's EU DPA table likewise require manual entry or feeds that you supply.